Active calls, misses, rejects and queue pressure are the measures a supervisor can follow live in one of the Zoom Phone patterns. The data comes from call events and from `phone.*` webhooks, which are event notifications pushed to the integration. In the partner-built Zoom plugin for Claude, hosted in Anthropic's `knowledge-work-plugins` GitHub repository, this is the fifth high-level scenario, called Real-Time Supervisor Dashboard.